To manage a named identity that is not a person inside an Anthropic organization as code, Terraform users declare a service account. The Anthropic Terraform provider, currently a public beta installed from `anthropics/anthropic`, models this non-human identity in the caller's organization with a dedicated resource type. That resource type is named `anthropic_service_account`.